"Save or delete files" is the step just before archiving when a platform on Claude Platform deletes an Enterprise Frontier Safeguards (EFS) customer's user profile. In it, the platform downloads the files and message batch results that it needs from each linked workspace and deletes those that it must erase. The step can't be postponed. Archiving leaves those files and results undeleted, yet blocks both download and deletion afterward, and it can't be undone. It also stops requests, though not always at once.